**`resized_size`: computing Claude's resize target in Python**

The reference function `resized_size` returns the size Claude resizes an image to, and it should replace hand-scaling to the edge length. The visual token limit decides the outcome for nearly all photos and screenshots; the edge limit takes over only for elongated images such as panoramas or tall phone screenshots. With the standard-tier defaults, 1920×1080 gives 1456×819, not 1568×882. High-resolution-tier models use `max_edge=2576` and `max_tokens=4784`.

```python
import math


def count_image_tokens(width: int, height: int) -> int:
    return math.ceil(width / 28) * math.ceil(height / 28)


def resized_size(
    width: int,
    height: int,
    max_edge: int = 1568,
    max_tokens: int = 1568,
) -> tuple[int, int]:
    def fits(w: int, h: int) -> bool:
        return (
            math.ceil(w / 28) * 28 <= max_edge
            and math.ceil(h / 28) * 28 <= max_edge
            and count_image_tokens(w, h) <= max_tokens
        )

    if fits(width, height):
        return (width, height)
    if height > width:
        resized_h, resized_w = resized_size(height, width, max_edge, max_tokens)
        return (resized_w, resized_h)

    aspect_ratio = width / height
    lo, hi = 1, width
    while lo + 1 < hi:
        mid = (lo + hi) // 2
        if fits(mid, max(round(mid / aspect_ratio), 1)):
            lo = mid
        else:
            hi = mid
    return (lo, max(round(lo / aspect_ratio), 1))
```